**House triggers, then DPIA, then policy conflicts**

Screening a processing activity in Anthropic's claude-for-legal Privacy Counsel plugin follows a fixed path: house trigger check → mandatory DPIA check → privacy policy conflict check. House triggers are the team's own criteria for requiring a privacy impact assessment. The middle step, which concerns a data protection impact assessment, depends on GDPR being part of the regulatory footprint. A vaguely described activity gets clarified before any of the three begins. This sequence defines the workflow of `/privacy-legal:use-case-triage`.